**`match response.stop_reason` after a maximum-length call (Python)**

`match response.stop_reason` splits the result of a long Claude Messages API request into three branches. The `model_context_window_exceeded` case means the context limit was reached, the `max_tokens` case means exactly the requested number of tokens came back, and the default case covers natural completion. In every branch, `response.usage.output_tokens` reports how many tokens were generated.

```python
response = client.beta.messages.create(
    model="claude-opus-5-6",
    messages=[{"role": "user", "content": prompt}],
    max_tokens=20000,
)
match response.stop_reason:
    case "model_context_window_exceeded":
        print(f"Generated {response.usage.output_tokens} tokens (context limit reached)")
    case "max_tokens":
        print(f"Generated {response.usage.output_tokens} tokens (max_tokens reached)")
    case _:
        print(f"Generated {response.usage.output_tokens} tokens (natural completion)")
```